If a change was made in the Claude Console and your Google Cloud project's logs don't show it, the gap is expected on Claude Models on Google Cloud (Anthropic managed). Cloud Audit Logs captures the offering's API activity only for requests that go through the `claude.googleapis.com` service. Its Admin Activity logs note when the Claude Console is opened, and later events can go unrecorded. The feature that records console changes is the Activity Feed, which belongs to the Compliance API and requires turning that API on.